A documentation-translation tool on the Claude API works in open-source repositories where any contributor can change `CLAUDE.md`, and its users don't expect that file to be trusted. The developer knows it must reach Claude inside a `tool_result` block but cannot count on a tool call happening unprompted.

There are two routes. The developer can tell Claude to read the file with a tool, leaving the file's text out of that request. Or the application can append the call itself after the next user message:

1. An `assistant` message with a `tool_use` block for a file-reading tool that is declared in `tools`.
2. Directly after it, a `user` message whose `tool_result` holds the file and has the matching `tool_use_id`.

Both messages stay in the history from then on. When a contributor changes the file, the application leaves the old pair alone and appends a fresh pair with a new `id`.